Tab-key suggestions would save a lot of typing for a dental-supply wholesaler's developer, who works in PowerShell. He copied a setup command from a colleague's notes, where the quote marks had been stripped, and the first argument seems to vanish.

The `ant` CLI, the shell client for the Claude API, provides completion for four shells: `zsh`, `bash`, `fish` and `pwsh`. The command takes the shell's name after a quoted `@completion`:

```sh
ant '@completion' pwsh
```

The quotes have to stay. Without them, PowerShell treats `@completion` as a variable and drops it, so `ant` never receives that argument. Colleagues on other shells use the same form with a different last word: `ant '@completion' zsh`, `ant '@completion' bash` or `ant '@completion' fish`.